After moving to a new city for a data analyst job, Hao Jovanovic missed having people nearby who worked with the same AI tools he did. He wanted to sit in a room with them and hear what they were making. Claude Community Events cover that need: they are gatherings, part of Anthropic's Claude Community, where attendees meet others building with Claude. The hosts are Claude Community Ambassadors, people who build and lead the community in their own city with support from Anthropic. Ambassadors host these events globally, and the Claude Community page has listed them in cities across Spain, Japan and India, among other places. Hao can check that page for an event near him.